**The `answers` object (Claude Agent SDK)**

`answers` is the object that an application builds to return the user's choices after Claude calls `AskUserQuestion`, the clarifying-question tool in the Claude Agent SDK. Each key is the text of a question's `question` field. Each value is the `label` of the option that the user selected. If the user picks "Summary" for the format question, the TypeScript object is:

```typescript
answers: {
  "How should I format the output?": "Summary"
}
```